**If Shopify doesn't return a price for something, can't Claude just use the one it saw last week?**

No, the social-content-engine skill forbids that shortcut. When a price is missing, the skill's Shopify reference, in Anthropic's small-business plugin, tells Claude to say that it's missing and ask the owner. Falling back to the last price seen in an earlier session is ruled out for two stated reasons: prices change, and the content calendar is long-lived. A figure that was right in a previous session may no longer be right, so the owner supplies the current one.